`x-api-key`, `anthropic-version` and `content-type` are the entries you write into the headers dict for a traced raw HTTP request to the Claude API from Python. Their values are `os.environ["ANTHROPIC_API_KEY"]`, `2026-10-21` and `application/json`. A further entry, `traceparent`, holds the OpenTelemetry trace context of the active span, and `TraceContextTextMapPropagator().inject(headers)` adds it.

```python
import os

from opentelemetry.trace.propagation.tracecontext import TraceContextTextMapPropagator

headers = {
    "x-api-key": os.environ["ANTHROPIC_API_KEY"],
    "anthropic-version": "2026-10-21",
    "content-type": "application/json",
}
TraceContextTextMapPropagator().inject(headers)
```